To end up with a contract where removed language appears as red strikethrough, added language appears underlined in color, and each change has an explanation beside it, the user can state those requirements in the prompt to Claude. The request asks for a new file that copies the contract exactly and has track changes turned on. It also tells Claude to use a script so that the margin comments or suggestions are real ones. A document marked up this way is called a redlined contract.